A Python script that has Claude look up ferry timetables crashes when it treats a plain text block in the response as a browser action. It also has no idea when to quit.

A single list comprehension handles both problems. In the beta browser toolset of Anthropic's Python SDK, when you run without the tool runner, the calls meant for your driver are the `tool_use` blocks whose `toolset_name` equals the driver's own `toolset_name`. The driver, `browser` below, is your subclass of `BetaAbstractBrowserToolset20260801`.

```python
calls = [
    block
    for block in response.content
    if block.type == "tool_use" and block.toolset_name == browser.toolset_name
]
if not calls:
    break
```

The `type` test drops text blocks, and the name test drops tool calls that don't belong to this driver. An empty `calls` list means there is no browser call to answer, so Anthropic's example loop ends there with `break`.